**Q: I make small games in Unity and just started using Claude Code. I spotted a plugin called "Unity" on the Claude marketplace. Is that a community project, or does it come from Unity itself?**

It comes from Unity itself. The Unity plugin, listed on the Claude marketplace at claude.com/marketplace/plugins/unity, is described there as "Unity's official plugin for Claude Code." What it ships is a set of curated skills for Unity work, aimed at three broad goals: game development, monetization, and performance optimization. The plugin's scope therefore includes the building of a game, the ways the game earns money, and how well the game performs.